Two details should be settled before answering a question about breakout rooms in a Zoom Meeting SDK web app: the user's role, meaning host or participant, and the view type, meaning Client View with `ZoomMtg` or Component View with `ZoomMtgEmbedded`. Both bear on the answer, since breakout rooms are host-controlled and the supported APIs depend on the view. This check comes first in "Web Component View: Breakout Rooms (What's Possible)", a reference in the partner-built Zoom plugin from Anthropic's knowledge-work-plugins GitHub repository.